Reliable knowledge cutoffs differ across the Claude lineup. The term means the date through which a model's knowledge is most extensive and reliable.

| Model | Reliable knowledge cutoff |
| :---- | :---- |
| Claude Haiku 4.5 | Feb 2025 |
| Claude Haiku 5.5 | Jun 2026 |
| Claude Fable 5.2 | Jun 2026 |
| Claude Opus 5.6 | Oct 2026 |
| Claude Sonnet 5.6 | Oct 2026 |

Claude Haiku 4.5 also has a training data cutoff, which falls later, in Jul 2025.